A team lead at a logistics company is drafting an onboarding note for new engineers. He wants to list by exact name every reviewer that comes with the pull request plugin the team uses, so newcomers can mention the right one.

That plugin is Anthropic's PR Review Toolkit, and it contains six agents:

1. `comment-analyzer`, for code comment accuracy and maintainability
2. `pr-test-analyzer`, for test coverage quality and completeness
3. `silent-failure-hunter`, for error handling and silent failures
4. `type-design-analyzer`, for type design quality and invariants
5. `code-reviewer`, for general code review against project guidelines
6. `code-simplifier`, for simplification and refactoring

The names are worth putting in his note because the plugin's troubleshooting advice, for cases when a requested review does not run, includes mentioning the agent type explicitly.